**Q: `AnthropicFoundry`: if I give it `resource`, what URL does it end up using? And when would `base_url` come in?**

When you pass `resource` to the Anthropic SDK's Foundry client for Claude in Microsoft Foundry, the SDK builds the URL as `https://{resource}.services.ai.azure.com/anthropic/`. The `base_url` parameter is the other way to say where requests go: you supply that full base URL directly. The two parameters are mutually exclusive, so provide one or the other. In Python:

```python
import os
from anthropic import AnthropicFoundry

key = os.environ.get("ANTHROPIC_FOUNDRY_API_KEY")

# Either the resource name...
client = AnthropicFoundry(api_key=key, resource="example-resource")

# ...or the full base URL
client = AnthropicFoundry(
    api_key=key,
    base_url="https://example-resource.services.ai.azure.com/anthropic/",
)
```